**Q: Don't I still need the 1M context and interleaved thinking beta headers after going from Claude Haiku 4.5 to Claude Sonnet 5.6? I'm afraid of losing features.**

A: Claude Sonnet 5.6 needs neither header. When migrating from Claude Haiku 4.5, Claude Sonnet 4.5, or Claude Sonnet 4, remove both:

- `context-1m-2025-08-07`
- `interleaved-thinking-2025-05-14`

You keep thinking between tool calls, because adaptive thinking on Claude Sonnet 5.6 runs between them automatically.

Code coming from Claude Sonnet 4 has two more to remove: `output-128k-2025-02-19` and `token-efficient-tools-2025-02-19`.

One header gets replaced instead of simply dropped. If you send `fine-grained-tool-streaming-2025-05-14`, switch to `eager_input_streaming: true` on each user-defined tool that needs it.